A nightly inventory-audit job changed its output the morning after a teammate edited the assistant's instructions. The job starts sessions in Claude Managed Agents (beta, header `managed-agents-2026-04-01`), where a session is a run of a previously created agent. The CreateSession request body requires two fields, `agent` and `environment_id`, and the form of `agent` explains the surprise.

A string ID is shorthand for the agent's latest version:

```json
{ "agent": "agent_abc123", "environment_id": "env_abc123" }
```

An object of the form `{type: "agent", id, version}` names a specific version:

```json
{
  "agent": { "type": "agent", "id": "agent_abc123", "version": 4 },
  "environment_id": "env_abc123"
}
```

The audit job should send the object so that it keeps running the version it was tested with. A test script that should pick up each edit can keep the string. In Python and TypeScript, the method is `client.beta.sessions.create`.